**Worked example: from search to lineage with the Synapse.org connector in Claude**

A researcher working on Alzheimer's disease wants existing data to reuse and has not yet linked Synapse to Claude.

*Connecting.* As an individual Claude user, she opens Synapse.org in the connectors directory, connects it to Claude, and follows the instructions to authenticate with her Synapse.org account.

*Searching.* The connector lets Claude look for reusable scientific data across the entire Synapse.org platform, so she begins broadly and then tries a second data type:

```
Find RNA-seq datasets related to Alzheimer's disease in Synapse
```

```
Search Synapse for single-cell transcriptomics datasets
```

*Looking inside a project.* Authorized users can see the hierarchy of folders, files, tables and datasets within a project, which helps with organizing and monitoring data assets. She asks about one project and includes its syn identifier, the ID beginning with "syn" that points to a particular project, file or dataset:

```
Give me a quick overview of the data assets in the SEA-AD challenge project with agentic track (syn66496696)?
```

*Checking provenance.* Before building on any data, she wants to understand how it was processed in the past. The connector retrieves provenance information for entities in Synapse, and prompts for it can also name the target by identifier. For a file and for a dataset, the requests take this form:

```
What's the processing history for file syn51543273?
```

```
Show me the data lineage and upstream dependencies for the dataset syn68719289
```